Between Anthropic's approval of your user profile and the start of real traffic, there is one more job on Claude Platform's whole-application path for Enterprise Frontier Safeguards (EFS), the path where a single profile covers the entire application. You need to see new objects arrive in your bucket. To check for them, send test requests and then inspect the bucket. This is the Verify step of the setup.